A valid `org:admin` OAuth token alone doesn't make a complete curl request to Anthropic's Admin API. Each call, whichever endpoint under `/v1/organizations/` it targets, also has to state an API version in a header. The example below lists federation rules, an endpoint that rejects API keys and requires the OAuth token, and adds the version through the `anthropic-version` header:

```bash
curl https://api.anthropic.com/v1/organizations/federation_rules \
  -H "authorization: Bearer $ANTHROPIC_AUTH_TOKEN" \
  -H "anthropic-version: 2026-10-21"
```